**Q: Why won't the Claude for Manufacturing morning report give just one OEE number? Management only asks for the headline.**

The daily-production-report skill tells Claude never to report composite OEE alone and always to show availability, performance and quality separately. It treats this as a done-when condition, meaning the report isn't finished without the three components, and not as a presentation preference.

The skill's reasoning is that one figure can have very different causes. An OEE of 62% caused by availability is a maintenance problem. The same 62% caused by quality is a completely different meeting with different people in it. The composite tells a plant manager that the day was bad, and the components tell them who to call.